Big pictures and few words, delivered as an HTML artifact, is the output format one community plugin asks Claude to use when explaining a subject. The explanation is aimed at a reader who knows nothing about that subject. This instruction comes from the eli5 skill, whose plugin is also named eli5 and is published in the GitHub repository anthropics/claude-plugins-community. The plugin's README describes the result in similar terms, as "a HTML artifact with big pictures and very few words".